The Azure subscription is the unit for which Anthropic sets retention on Claude in Microsoft Foundry. For each subscription, Anthropic configures what it retains from the calls to Claude made through Foundry. A customer who wants to know how a given subscription is configured has two possible contacts: the Anthropic account team or the Microsoft seller. Either one can be asked, under both hosting options, Hosted on Azure and Hosted on Anthropic.